**Scheduled tasks and sessions under the unified Claude experience**

The unified Claude experience, the Claude Enterprise merger of Chat and Cowork, leaves most scheduled tasks running with no changes when it is turned on. Tasks that use files or tools on a member's computer have a condition attached: that computer has to be on and the Claude desktop app has to be open. Session history carries over, and sessions that were run locally stay on the computer where they ran.